A bridge engineer spends most of her day in Bentley STAAD.Pro and already uses Claude for other work. She wonders whether there is a ready-made way to connect the two, and who would have built it.

The OpenSTAAD MCP Server fits her question. It is an MCP server, a connector that gives Claude a set of tools, built for Bentley STAAD.Pro. It reaches the software through the OpenSTAAD API, the programming interface named in its description: "MCP server for Bentley STAAD.Pro via the OpenSTAAD API." The maker is Bentley Systems Inc.

To get it, she opens its plugin listing in the Claude marketplace at claude.com/marketplace/plugins/openstaad-mcp-server and selects "Add to Claude." STAAD.Pro must be installed on her machine and running for the server to work.